**`kubectl patch secret` with `tunnel-domain` set to `null`**

On a Helm install of a Claude Enterprise MCP tunnel, this command deletes the domain that setup stored:

```bash
kubectl -n mcp-tunnel patch secret mcp-tunnel -p '{"data":{"tunnel-domain":null}}'
```

Use it to correct a domain or ID when the setup component issues the server certificate. From the moment it runs, new pods can't start until setup passes. Have the command that runs setup written out in advance, and execute it immediately after the patch. An install with another name uses that name wherever `mcp-tunnel` appears.